**Adding a new connector next week. Do I need to edit every custom role?**

It depends on each role's "All connectors" row on the Connectors tab. In a Claude Enterprise organization, a custom role with that row set to "Always allow," "Needs approval," or "Blocked" covers the new connector at the same level automatically. A role whose "All connectors" row is set to "Custom" treats the new connector as "Blocked" until you set it. After an Owner or Primary Owner adds the connector, edit the roles that use "Custom" and should have it. Also review roles at "Always allow," since they pick up the new connector automatically, within the organization-wide tool policy.